**Making Claude look tools up on demand (Python)**

To keep a tool's definition out of what Claude reads until Claude needs it, a developer marks that definition with `"defer_loading": True`. Claude also needs a way to find the marked tools, so the tools list gets one extra entry supplied by Anthropic, with the type `tool_search_tool_bm25_20251119`. This Python list defers a GitHub tool:

```python
tools = [
    {"type": "tool_search_tool_bm25_20251119", "name": "tool_search_tool_bm25"},
    {
        "name": "create_github_issue",
        "description": "Open an issue in a GitHub repository",
        "input_schema": {
            "type": "object",
            "properties": {"title": {"type": "string"}},
        },
        "defer_loading": True,
    },
]
```

Together, the extra entry and the flag turn on the Claude API feature called tool search.